A scrum master has had her assistant connected to the team's test data but does not know what to type. She wants sample requests to copy before stand-up.

The TestDino Plugins README offers example prompts for an AI agent connected to the TestDino MCP server, the service that links agents to TestDino data. They are plain sentences:

```text
Show test runs from the last hour
List failed test cases from the latest run
Find flaky tests in TestDino from the last 3 days
Debug the failing test case "visual.spec.js" in TestDino
Create a manual test case in TestDino for checkout
List releases in TestDino for project xyz
Mark TC-156 as passed in RUN-12
Assign TC-156 in RUN-12 to alice@example.com
```

The first three give her a picture of recent results. The fourth investigates one named failure. The rest create a manual case, list a project's releases, and record a result or assign a test case to someone within a run.